**All MCP Lead Maintainers leave. Who's in charge?**

The Core Maintainers. SEP-2085 (created 2025-12-05) requires them to appoint a successor within 30 days when no Lead Maintainers of the Model Context Protocol project remain. Two different voting thresholds apply, and they are easy to confuse. Choosing the new Lead Maintainer takes a majority vote of the Core Maintainers. Running the project in the meantime takes more: until a new Lead Maintainer is appointed, it operates by two-thirds vote of the Core Maintainers. SEP-2085 has Final status and preserves the accepted design, so it does not show changes made afterward.